Compaction on demand (on-demand compaction, in beta on the Claude API) is the method for shortening a computer use history when the model has preserved thinking. The alternative, pruning, means removing older screenshots from the history. It should be avoided on these models because it invalidates the thinking that comes later in the conversation. Models without preserved thinking follow the opposite advice: prune older screenshots.